**Finding out which events and methods a mod can use**

While writing a mod for Claude Code v2.1.287 or later, two questions come up: which events and methods does the installed version provide, and what does Claude Code actually read from the mod's code? A mod is a plugin with an event-handling entry file. Two aids answer these questions together. One is the set of type declarations Claude Code writes next to the mod, and the other is the command `claude plugin validate`.